The Claude Opus 5.6 bucket exception for Enterprise Frontier Safeguards (EFS) on Amazon Bedrock (beta) lets you go without your own Amazon S3 bucket for that model when AWS confirms that zero data retention is on. Do not assume that the exception extends to other models. Before using any other model without a bucket, ask AWS.